Years of charts and old database queries have piled up at the museum where Elena manages ticketing. She suspects they already record how the staff define attendance and revenue, and she wonders whether a tool could learn from them so that nobody has to explain it all again.

Atlan's Analytics Agent plugin, listed in the Claude marketplace, starts from exactly that material. According to Atlan's listing, the plugin extracts the context in a user's dashboards and past queries, adds detailed information to it, and validates it. The next steps belong to the user. Elena would store that context locally or save it to Atlan Trident, the other storage destination the listing names. Then she would ask it questions and build a dashboard. The plugin handles extracting, enriching and validating, while she chooses where the result is kept.